A small nonprofit's volunteer administrator, Grace, copies one settings file to each laptop with a script and lists no allowed hosts, expecting outside plugin catalogs to be unreachable. In Claude Desktop on third-party (3P) 20.24353.0 or later, they are reachable. On a device whose only configuration is the local configuration file, including a copied one, a user can add a marketplace from any public HTTPS address while `allowedEgressHosts` is unset or holds only entries for Web Fetch alone or for Code sessions alone.

Claude Desktop then allows the marketplace's host, the public hosts that it names for its plugins, and `registry.npmjs.org`, only for the commands that fetch the marketplace and its plugins.

Grace can set `allowedEgressHosts` to an empty list (`[]`) to keep these hosts closed, which also limits Code sessions. Setting `userPluginMarketplacesEnabled` to `false` stops users from adding marketplaces.